The `build-agent` skill in Anthropic's Small Business plugin addresses requests that are really several tasks, with "Manage my whole month-end" as its example. It tells Claude to say so and propose a split, since one oversized skill breaks in ways that are hard to find. The advice is to start with the piece that takes the most time by hand. The skill holds that momentum matters more than completeness here, and that an owner with one working skill builds three more.